Dev manages enablement at a design agency on Claude Enterprise and wants to see which members are active in each project. He has been reading the person listed as each project's creator and wonders why only one name ever turns up.

That person comes from `created_by`, which describes who created the project. A per-member breakdown in the Claude API's Get Project Usage endpoint (`GET /v1/organizations/analytics/projects`) comes from the row's top-level `user_id` field, and that field is present only when the request grouped by `user_id`:

```bash
curl -g "https://api.anthropic.com/v1/organizations/analytics/projects?group_by[]=user_id" \
    -H 'anthropic-version: 2026-10-21' \
    -H "Authorization: Bearer $ANTHROPIC_API_KEY"
```

The value is a tagged user identifier such as `user_...`. The key needs the `read:analytics` scope, and `order_by` returns 400 when combined with `group_by[]`.